**Q: How do I keep my hooks and CLAUDE.md out of a Claude Code CI job?**

Add `--bare` to the `claude -p` command. In CI and other scripted environments, the flag makes Claude Code start without loading your hooks, auto memory, or `CLAUDE.md`:

```bash
claude --bare -p "What does the auth module do?"
```

Bare mode also skips auto-discovery of skills, custom commands, subagents and MCP servers, which shortens startup. Settings files and their permission rules are still read. Leave the flag off and `claude -p` loads things as an interactive session would: it runs the hooks in the project's `.claude/settings.json` and connects the MCP servers in its `.mcp.json`, even in a folder you have never trusted, with no trust dialog or per-server approval prompt.